Changing the gateway address for Claude Platform on AWS takes an AWS-specific setting in the Anthropic CLI (`ant` 1.42.0 or later). A developer who exports `ANTHROPIC_BASE_URL` or adds `--base-url` will see no effect, as neither is consulted on AWS. None of the AWS settings are read by `ant beta:worker`. For other commands, the override is the variable `ANTHROPIC_AWS_BASE_URL` or its flag form, `--aws-base-url`.